# Exercise: five budget questions about one Managed Agents session

**Setup.** A Claude Managed Agents session was created with async tools, which let the agent work while tool calls are open, and a `budget` amount of "500". The agent has started two scripts that make tool calls. Script A waits on a call that you must allow. The server has paused script B, on the same thread, because the agent has a lot of unread output. The session has just reached its budget.

**1. How large is the budget?** The amount is in cents, so it is $5.

**2. Can the list cost end above $5?** Yes. New calls don't run at the budget, but open scripts and their open calls can continue, and A's call still runs if you allow it.

**3. Which waiting costs runtime?** Any time the session is `running` counts, including time when the agent only waits for a script or for a call the server runs. A call that waits on you accrues no runtime once nothing else runs and the session is idle. A script left open after a refusal or an error accrues runtime while it works, and can accrue it while paused for unread output.

**4. You want to keep both scripts. What comes first?** Raise or remove the budget before any open call on that thread gets a result, which here means before you answer A's call. Otherwise the server ends B, and it ends A if A makes another call after its first budget error. On a thread where only MCP Tasks run, the server cancels them and ends their scripts.

**5. Can you tell the agent to wrap up?** A `user.message` at the budget returns a 400, even though async tools sessions normally accept one at `requires_action`.

A session created without a `budget` can't be given one later.